Hotel guests chatting with a concierge agent see their text bubble appear before the server has confirmed anything. To link each bubble to its echo in the feed, the developer compares message text. That breaks the first time a guest answers "yes" twice.

A locally rendered message of this kind is called optimistic. In Claude Managed Agents, the server assigns each event's `event.id`, and how a client maps an optimistic message to that ID is application-specific. Two approaches are typical:

- Use the return value of `events.send()`, which in the TypeScript SDK is `client.beta.sessions.events.send(session.id, { events: [...] })`.
- Use FIFO (first in, first out) ordering, pairing the oldest unmatched bubble with the next new `user.message` ID.

Match on IDs with care, since a queued `user.message` appears on the stream twice: first with `processed_at` as `null`, then with a timestamp that marks it acknowledged.